**Q: I'm benchmarking Claude Sonnet 5 against Claude Sonnet 5.6 with identical request bodies, apart from the model ID. Is that a like-for-like comparison?**

Only if those requests set an effort level. With none set, Claude Sonnet 5 runs at `high` and Claude Sonnet 5.6 runs at `medium`, so identical bodies would compare two different levels. Claude Sonnet 4.6 and Claude Sonnet 5.5 also default to `high`, and the same mismatch appears when you benchmark against them.

Set the effort level to `high` explicitly on your `claude-sonnet-5-6` requests to stay at the level your current model used by default. Alternatively, since you already have a benchmark, test several effort levels on Claude Sonnet 5.6 and choose from the results.